Two attorneys share supervision at a law school: one oversees immigration matters and the other oversees tenants' cases. Before customizing anything, each wants to know what students would ask a new client if nobody changed the questions.

The legal-clinic plugin in the anthropics/claude-for-legal repository has generic intake defaults, the baseline topics for a first client interview. Both the `client-intake` skill and the `/legal-clinic:build-guide` skill use the same lists.

For Immigration, the defaults cover status, entry, prior applications, country conditions, family, criminal history and timeline urgency. For Housing, they cover housing type, what happened, the lease, habitability and timeline.

When either attorney runs `/legal-clinic:build-guide`, the skill tells Claude to display the list for the chosen practice area and ask what to add, remove or change. Each attorney can write a separate guide, since the plugin allows one per practice area.